A disk failure at a genealogy website destroyed the database where a developer had been saving daily Claude Code statistics. He has two worries about rebuilding it: that the older days have expired, and that hundreds of requests will add to the bill.

Neither applies to the Claude Code Analytics API. Calls to it are free. Historical data is retained and accessible through the API, and no deletion period is specified for it.

Each request returns metrics for a single UTC day, so the rebuild loops over dates and changes `starting_at` each time:

```
https://api.anthropic.com/v1/organizations/usage_report/claude_code?starting_at=2025-09-08&limit=1000
```

`limit` defaults to 20 records per page and allows up to 1000. While `has_more` is `true`, pass the `next_page` value as `page`. The requests need Admin API credentials, such as a Console Admin API key or an access token with the `org:admin` scope; keys scoped to a single workspace don't work.